**A `platform_memory_deleted` event in the Compliance API Activity Feed has IP `0.0.0.0`. I take it that means Anthropic's backend did it?**

You can't draw that conclusion from the address. On four memory activities, an `ip_address` of `0.0.0.0` means only that no client address was recorded:

- `platform_memory_store_created`
- `platform_memory_created`
- `platform_memory_updated`
- `platform_memory_deleted`

The value says nothing about whether the user or Anthropic performed the action. For these activity types, treat `0.0.0.0` as a missing address in your processing. A rule that labels such events as Anthropic-initiated, or as user-initiated, on the basis of this IP would have no support in the data.